**When I package a Claude plugin, do I have to choose between remote and local MCP servers?**

You don't. MCP servers are how a plugin brings tool connections to Claude, and a single plugin can bundle remote MCP servers, local MCP servers or a combination of the two. The type you include does affect where users can reach it. A plugin that references a remote MCP server makes it available everywhere once the plugin is added. A plugin that references a local MCP server works in Cowork and Claude Code, and it doesn't work in chat.